**Writing a switch on `stop_reason` for a streaming agent. Which branches retry and which give up?**

*Claude API, custom tools with `eager_input_streaming: true`.*

That flag streams tool input without server validation, so any stop other than `tool_use` may leave a tool call cut off. None of these branches runs a tool, and each recovers differently:

- `max_tokens`: retry with a higher `max_tokens`.
- `model_context_window_exceeded`: shorten the conversation.
- `pause_turn`: continue the turn without running any tools.
- `refusal`: stop.
- `schema_enforcement_failed`: stop, as with a refusal.

Only the `tool_use` branch executes tools, and it validates the parsed input against the tool's schema first. Avoid deciding by whether a `tool_use` block parsed, because truncated input usually comes back as a valid-looking partial object.